No logs, no tickets: a Claude-powered agent that plans school-bus routes is still in development, and its engineer is tempted to generate a hundred test requests straight from the system prompt.

Synthesizing inputs is a valid way to fill an eval, the set of graded examples that shows whether a change to a Claude app helped. It is the lowest-fidelity source, and it shouldn't be done cold. The procedure:

1. Read the system prompt, tool descriptions, and any docs or tests.
2. Get three to five real examples from the app's owner.
3. Get one sentence on what makes a case hard in this domain.
4. Generate variations of those examples that exercise the flow.

Inputs invented from the prompt alone come out simplistic, and steering them afterwards costs the owner more than writing cases would have.